**Design note: a per-platform model table for Claude Sonnet 5.5**

Our service reaches Claude Sonnet 5.5 through more than one platform, so the model ID (the string that names a model in a request) lives in a single Python table.

```python
SONNET_5_5_IDS = {
    "claude_api": "claude-sonnet-5-5",
    "amazon_bedrock": "anthropic.claude-sonnet-5-5",
    "amazon_bedrock_runtime": "global.anthropic.claude-sonnet-5-5",
    "microsoft_foundry": "claude-sonnet-5-5",
}
```

The dictionary keys are our own labels, and the values are the IDs that each platform uses. Three kinds of information stay out of the table, and maintainers look them up on Claude Platform pages instead.

*Naming rules.* The table does not explain how an ID is built. Anyone editing a value should first read "Model IDs and versioning" at https://platform.claude.com/docs/en/about-claude/models/model-ids-and-versions, which describes how model IDs, aliases and pinned snapshots work.

*Prices.* Claude Sonnet 5.5 has a base price of $2 per million input tokens and $10 per million output tokens, but other rates apply to batch and cached traffic. Batch API requests are 50% off. A prompt caching read costs 5% of the base input price on Claude Sonnet 5.5 and 2.5% on Claude Fable 5.2, so one constant cannot serve every model. The full price list, with batch discounts and prompt caching rates, is at https://platform.claude.com/docs/en/about-claude/pricing.

*Lifecycle.* Claude Sonnet 5.5 has the status Active (legacy), and its retirement comes not sooner than September 28, 2027. Claude Sonnet 5.6 is the current Sonnet model. When a maintainer adds any model to the table, the Model deprecations page at https://platform.claude.com/docs/en/about-claude/model-deprecations shows whether it is still supported and which retirement commitment applies, since that page gives the lifecycle status of every Claude model.